**From first request to reusable skill: a sequence**

Kevin Martin's article "How the Claude Code team uses Artifacts" (December 16, 2026) explains how to start an artifact and tells how one engineer's artifact left behind a skill. An artifact is anything Claude makes for a user, such as a document or a prototype.

**The general method**

- *Request.* The user asks Claude for an artifact and describes what it should display. For first-time users, Martin offers a template: "Make an artifact that shows [what you want to see]."
- *Revision.* After receiving the first version, the user can request changes in plain language.

**One engineer's case, as Martin reports it**

- *Before building.* An engineer on the Claude Code team faced a project with many open design choices and asked Claude to put every design decision on one artifact. Each decision came with a description, a diagram, an example, and Claude's recommendation with supporting evidence.
- *The next morning.* The engineer submitted their picks and overruled Claude on a couple of them. Claude then started building in the repo.
- *Afterward.* The artifact had done its job. Martin counts it as a "midput," the user research team's word for the half-finished work Claude makes between inputs and outputs. The engineer liked the format enough to have Claude save it as a skill they can rerun.

Martin presents that last step as an example of holding on to part of an ephemeral artifact, one that is useful only briefly and not maintained, before it is discarded.